**An inner run that no longer shares the outer session's ID**

Olek operates a self-hosted runner for Claude Code sessions. Some of his sessions launch `claude -p` from inside themselves as part of a build script. His log tooling was written when that inner run used the same session ID and transcript as the session around it. After an update the two no longer matched, and his reports broke.

Claude Code 2.1.317 (November 3, 2026) added an environment variable that brings the earlier behavior back. Olek sets it to `1` on the self-hosted runner:

```
CLAUDE_CODE_DISABLE_NESTED_SESSION_ID=1
```

With `CLAUDE_CODE_DISABLE_NESTED_SESSION_ID` set this way, `claude -p` run inside a session uses that session's ID and transcript, as in earlier versions. The variable was introduced for self-hosted runners, so the runner is where Olek sets it.